A founder has built a tool that turns meetings into accurate text, yet his pilot users stop opening it after a week. He wonders what a company in a similar spot learned, and what it demanded from the model underneath.

Stewart White, VP of Growth at Attention, described that lesson in Anthropic's case study on the company, which automates sales admin with Claude. "We realized early on that just transcription was not enough," he said. "Sales teams did not need more text; they needed action." Attention wanted a system that could understand sales methodologies, identify churn risks before they happened and autonomously update a CRM, the customer-record system. Scale mattered too. White said: "We needed a model with a massive context window that didn't degrade in performance as data volume increased." A context window is the amount of text a model can take in at once.